**Missing before-and-after views in session records**

Samira leads a team that runs Claude Code on a self-hosted runner. She likes to read session transcripts to coach junior engineers, and lately some shell commands that edited files show no record of which lines changed.

Nothing is broken. Claude Code 2.1.330 (November 20, 2026) changed Bash commands on the self-hosted runner to skip the file diff, the line-by-line view of a change, when nothing needs it. As a result, transcripts can lack the diff.

To get every diff, `bashEditDiffEnabled` must be set to true in managed settings:

```json
{
  "bashEditDiffEnabled": true
}
```

Samira asks the administrator who maintains the managed settings to add the key. With it set to true, Bash commands on the self-hosted runner no longer skip the diff.